To keep a sandboxed command separate from the person who started it, the alpha Windows support of Anthropic Sandbox Runtime (srt) runs the command under a dedicated account instead of the calling user's. That account is `srt-sandbox`. Getting there takes two steps: a broker uses `CreateProcessWithLogonW` to start a runner process as the sandbox account, and the runner then spawns the target inside a job object with a restricted token. The program that performs this two-hop launch is the bundled helper `srt-win.exe`.